Endpoint security on some Macs blocks OpenShell's binaries, and the claude-quickstarts `openshell-policy/` demo has a way to run there anyway: the gateway goes into a Docker container. Credentials are then handed out selectively. `make dispatcher` is never given `OPS_ANT_PROFILE=1`, while `make demo`, `make reviewer`, `agentpolicy stop` and `agentpolicy resume` take it because they need the user's API credentials. Apart from the containerized gateway, every part of the demo in this setup runs through `scripts/ops`.